Approval Request is a sample Zoom Team Chat card in the Zoom plugin's message card reference, part of Anthropic's knowledge-work-plugins repository. It combines a `head` title with four `body` components in this order: a `message`, a `fields` block, a `divider` and an `actions` row. In that row, Approve has the `Primary` style, Reject has `Danger` and View Details has `Default`.

```javascript
{
  "content": {
    "head": { "text": "Expense Approval Required" },
    "body": [
      { "type": "message", "text": "John Doe submitted an expense report" },
      {
        "type": "fields",
        "items": [
          { "key": "Amount", "value": "$500.00" },
          { "key": "Category", "value": "Travel" },
          { "key": "Date", "value": "Feb 9, 2026" }
        ]
      },
      { "type": "divider" },
      {
        "type": "actions",
        "items": [
          { "text": "Approve", "value": "approve_500", "style": "Primary" },
          { "text": "Reject", "value": "reject_500", "style": "Danger" },
          { "text": "View Details", "value": "details_500", "style": "Default" }
        ]
      }
    ]
  }
}
```